Zeus is an agent that Insight Health built on the Claude Agent SDK and paired with Claude Tag, Anthropic's beta Slack teammate, in its high-volume production alerts channel. Anthropic's September 2026 article said the two agents had deliberately different access. Zeus ran on the company's Claude API organization covered by a Business Associate Agreement (BAA), so it could query production data, masking protected health information (PHI) before the data reached Slack. Claude Tag saw the codebase and Linear, so it knew the code patterns and ticket history.